A facilities head at a manufacturer proposes using AI to schedule maintenance crews. The general counsel searches the company's list of past decisions on AI and finds nothing resembling it.

For a use case with no registry match, the use-case-triage skill in Anthropic's claude-for-legal ai-governance-legal plugin tells Claude to default to CONDITIONAL pending an AI impact assessment (AIA). Claude gives a preliminary read on risk and routes the proposal to the assessment. The skill's wording is:

> "This use case isn't in your registry yet. Defaulting to CONDITIONAL pending an AI impact assessment. Here's my preliminary read on risk: [preliminary read]. Next step: run the impact assessment, and I'll add the use case to the registry once classification is settled."

Triage only classifies, flags and routes; the aia-generation skill does the deep work. The registry entry is added after the classification is settled.